**`/status` on a computer that refuses an organization's commands**

`/status` in Claude Code reports when a computer doesn't accept the commands that an organization set in the Enterprise Admin Console. It says that Claude Code `runs commands only from the organization whose commands ran here first`. On such a computer, neither `hooks` nor `statusLine` from the JSON on the console's **Claude Code** page applies. Those are the two JSON settings that run commands on the developer's computer.